A chess coaching site shows a "limited access" banner to restricted users. The designer asks when the banner should come down, and the developer plans to remove it whenever Anthropic announces that the restriction is over.

The matching event in organization webhooks (Claude API, beta) is `user_profile.enforcement_action_resolved`. An enforcement action is a restriction or ban that Anthropic places on a user profile, and this event marks its end. Two things trigger it: Anthropic resolves the action, or the action's `expires_at` time passes.

The plan has two gaps. Delivery of user profile events isn't live, so Anthropic doesn't send this event. Also, deleting a profile ends its open actions with no `user_profile.enforcement_action_resolved` event, so the site must clear any stored banner itself on deletion. The banner can follow the profile's `enforcement_status` field, which reads `unrestricted` when no action is open.